**Comparison: nested and direct routes in Canopy's endpoint map**

The build plan for Canopy, a JIRA-like project management app, defines its routes in `shared/src/endpoints.ts`. The plan is `prompts/canopy/BUILD_PLAN.md` in the archived repository `anthropics/riv2025-long-horizon-coding-agent-demo`, built for the AWS re:Invent 2025 demo. Some routes sit under a parent resource, and others address a resource directly.

| Resource | Under a parent | Addressed directly |
|---|---|---|
| Issues | `createIssue` (POST) and `listIssues` (GET) at `/projects/:id/issues` | `getIssue`, `updateIssue`, `deleteIssue` (GET, PUT, DELETE) at `/issues/:id` |
| Sprints | `createSprint` (POST) and `listSprints` (GET) at `/projects/:id/sprints` | `updateSprint` (PUT) at `/sprints/:id` |
| Boards | `getBoard` (GET) at `/projects/:id/board` | `updateBoard` (PUT) at `/boards/:id` |
| Comments | `addComment` (POST) at `/issues/:id/comments` | none |

Issues and sprints share a pattern: they are created and listed through their project, then updated by their own id. The two lists differ in one respect, since `listIssues` takes `PaginationSchema` as its query and `listSprints` declares no query schema. A board is read through its project, while `updateBoard` uses the `/boards/:id` path with a body of `UpdateBoardSchema`. Comments nest under an issue rather than a project, and `addComment` accepts `CreateCommentSchema` and returns `CommentSchema`.

Projects have no parent. Their five endpoints are `createProject` (POST `/projects`), `listProjects` (GET `/projects`, with a `PaginationSchema` query and an array of `ProjectSchema` in response), `getProject` (GET `/projects/:id`), `updateProject` (PUT `/projects/:id`, body `UpdateProjectSchema`) and `deleteProject` (DELETE `/projects/:id`).

One issue route acts on several issues at once. `bulkUpdate` is a PUT to the fixed path `/issues/bulk`, with body `BulkUpdateIssuesSchema`, and it returns an array of `IssueSchema`.